**Q: I'm brand new to Dazzer, and the plugin comes with a whole pile of skills. Is one of them meant as the starting point?**

That would be using-dazzer. The Dazzer plugin's listing in the Claude plugin marketplace calls this skill "The entrance to a Dazzer memory", meaning the memory that you and your team's AI tools read from and save to. The skill sets out the verbs for working with that memory: read, save, correct, confirm, forget and track the work. It also covers two practices, which are checking before answering and saving what settles together with its source. Each of those practices is related to another skill in the plugin, namely checking-before-answering and capturing-what-settles.